**Briefing: Spend Visibility and Cost Controls in Claude Enterprise**

Anthropic announced new analytics and cost controls for Claude Enterprise, and they are now available for the Enterprise account type. The release gives admins more visibility into Claude spend and more control over it. It has four parts: usage and cost broken down by group and user, new value and usage tabs for Claude Code, analytics questions asked in plain language, and spend alerts.

*Usage and cost by group and user.* The analytics dashboard pairs output with cost. Examples of the output it reports are artifacts created, files edited, and skills and connectors used, and each appears next to what it cost.

*Claude Code tabs.* Claude Code has two new tabs, one for value and one for usage. The value tab reports three figures: productivity lift, cost per commit, and annual value. All three are estimates.

*Plain-language questions.* An admin can put a question to the analytics in ordinary words. Anthropic's example is asking which teams doubled their usage this month. The answer comes back as charts, which the admin can export.

*Spend alerts.* The fourth part is a set of notifications tied to percentage thresholds. Both admins and users receive them.

The first three parts describe what an organization is using and what that use costs, while the fourth gives notice as spending climbs.